**Does archiving finish the job? Questions about ending a Claude Enterprise MCP tunnel**

*We archived the tunnel in claude.ai. Is it gone?*
Not entirely. Archiving is the third of four steps in removing an MCP tunnel in Claude Enterprise. The order is to remove the connectors, stop the tunnel stack, archive the tunnel, and delete the stored credentials, and each step is finished before the next begins.

*What does archiving do, and what does it leave alone?*
It disconnects the tunnel's clusters and hosts, and it cannot be undone. It does not revoke tokens. For that reason the Owner opens the tunnel's page from **Organization settings > Tunnels**, chooses **Revoke** in the three-dot menu of each token under **Connect tokens** and **Setup tokens**, and only then chooses **Archive** in the three-dot menu at the top of the page.

*What if we just stop using the tunnel?*
The tunnel stack on your cluster or host goes on running until the tunnel is removed. Its tokens and its certificate authority (CA) also remain there.

*Who does which part?*
Someone with the Owner or Primary Owner role handles the work in claude.ai. The commands are yours to run, on every install of the stack.

*Why delete credentials when the tunnel is already archived?*
Deleting them keeps a new install from using the CA again. Do it on each install, with that install's own cluster context, name and directory. Once no install uses the CA, delete any backup of these credentials as well.

*Can we bring the tunnel back later?*
No. Removal is permanent.